Restricted organization creation is a Claude Enterprise setting that administrators should turn on whether or not they claim their domain. Claiming is the optional step that moves personal accounts on a verified domain into the organization. When an organization chooses not to claim, the existing personal accounts on its domain stay outside the organization, but restricted organization creation still stops new ones.